A data science student has an Anthropic key ready and assumes it is all she needs to try Anthropic's notebook on context-enriched document search.

The Python notebook in the Claude Cookbook guide "Enhancing RAG with contextual retrieval" (September 13, 2024) relies on several services. The `anthropic` library calls Claude, `voyageai` produces embeddings, `cohere` handles reranking, and `elasticsearch` powers BM25 search. She installs them in a notebook cell:

```python
%pip install --upgrade anthropic voyageai cohere elasticsearch pandas numpy
```

Three environment variables must be set before she runs the notebook:

```
VOYAGE_API_KEY
ANTHROPIC_API_KEY
COHERE_API_KEY
```

So besides her Anthropic key she needs keys for Voyage AI and Cohere. The guide also lists `matplotlib` and `scikit-learn` for data manipulation and visualization, though that install command does not include them.